Tail-latency levers on the Claude API, namely limits, retries and hedges, are not interchangeable. They are the levers for bounding the slowest tasks, the ones measured at p99, and which of them fits depends on why those tasks are slow. Diagnosis therefore comes first: a developer finds the cause of the slowness and only then picks the lever.